**Enabling only chosen tools from an MCP server (Claude API, Go)**

To give Claude `search_tickets` and leave the rest of an MCP server's tools off, disable tools by default and then enable that one by name. With the beta MCP Connector in the Anthropic Go SDK, both settings belong to `BetaMCPToolsetParam`: the default goes in `DefaultConfig`, and the per-tool entries go in `Configs`. This arrangement is an allowlist.

```go
toolset := &anthropic.BetaMCPToolsetParam{
    MCPServerName: "my-server",
    DefaultConfig: anthropic.BetaMCPToolDefaultConfigParam{Enabled: anthropic.Bool(false)},
    Configs: map[string]anthropic.BetaMCPToolConfigParam{
        "search_tickets": {Enabled: anthropic.Bool(true)},
    },
}
```